**A travel planner's sandbox call still succeeds today**

The team behind a trip-planning app has code in a `limited` cloud sandbox that creates new sessions through the Claude API. It works in every test, and they are tempted to leave it alone.

They should move it. In Claude Managed Agents (beta, header `managed-agents-2026-04-01`), session creation is one of the calls listed as failing from `limited` cloud sandboxes. Before December 14, 2026, only the errors marked "already fails" apply, such as the 403 for creating a memory store. Session creation carries no such mark, so its error reaches sandboxes in stages from that date.

Because the rollout is staged, a passing test says nothing about later behavior, even after December 14, 2026. The team checks each Claude API call in its sandbox code against the listed calls and relocates every match, whether or not it currently works.